# Worked example: returning a custom tool's result to a Managed Agents session (C#)

Custom tools in Claude Managed Agents are executed by your program. The agent's request arrives on the session stream as a `BetaManagedAgentsAgentCustomToolUseEvent`, and the program replies with a result event. In the C# SDK these beta methods sit under `client.Beta.Sessions.Events`.

The helper below calls `RunCustomTool`, a function you write that accepts the tool's name and its input as an `IReadOnlyDictionary<string, JsonElement>`.

```csharp
using Anthropic.Models.Beta.Sessions.Events;

var events = client.Beta.Sessions.Events;
Task Send(BetaManagedAgentsEventParams e) => events.Send(session.ID, new() { Events = [e] });

Task Run(BetaManagedAgentsAgentCustomToolUseEvent call)
{
    string text;
    bool failed = false;
    try { text = RunCustomTool(call.Name, call.Input); }
    catch (Exception ex) { (text, failed) = ($"{call.Name} failed: {ex.Message}", true); }
    return Send(new BetaManagedAgentsUserCustomToolResultEventParams
    {
        CustomToolUseID = call.ID,
        Content = [new BetaManagedAgentsTextBlock { Text = string.IsNullOrEmpty(text) ? "(no output)" : text }],
        IsError = failed,
    });
}
```

Follow three outcomes for a hypothetical tool named `lookup_order`:

1. **It returns "shipped".** The result has `CustomToolUseID` set to the call's ID, a text block containing "shipped", and `IsError` false.
2. **It returns an empty string.** The text becomes "(no output)", and `IsError` stays false.
3. **It throws with the message "order not found".** The exception is caught, `IsError` is true, and the text is "lookup_order failed: order not found". The agent reads that text.

All three travel through the same `events.Send` call used for user messages, since the result type is passed as a `BetaManagedAgentsEventParams` in the `Events` list.

Before invoking `Run`, check that the call is still open. A `BetaManagedAgentsUserCustomToolResultEvent` from the server can precede the call it belongs to. Add its `CustomToolUseID` to a set of closed calls, remove it from any approved calls still pending, and ignore a tool use event whose ID is in that set.